**Q: Our config stores a `version` for each Agent Skill we call through the Claude API. One format for all of them?**

There are two formats, and the Skill's source decides which one applies.

| Skill source | `type` in `container` | Version format | Example |
|---|---|---|---|
| Anthropic pre-built | `anthropic` | Date | `20251013` |
| Custom, uploaded by you | `custom` | Auto-generated ID | `skver_01AbCdEfGhIjKlMnOpQrStUv` |

You don't choose a custom Skill's version ID. It comes back in the create-version response, and the List Skill Versions API also returns it. Either kind of Skill accepts `"latest"` in place of an exact version. Store the value as a string, and quote it in JSON or YAML even when it looks numeric, as `20251013` does.